**I'm new to the BlackRock Advisor Center plugin for Claude, and I'm curious: what happens when I ask for something none of its other skills can do, like opening the tax evaluator?**

That is the job of the `ac360-capability-router` skill. Within the BlackRock Advisor Center plugin, it routes Advisor Center workflow requests of two kinds: those that belong in the web experience, and those that cannot be completed by another loaded skill or direct tool. The plugin's marketplace listing names a request to open the tax evaluator and a request to run a tax analysis among the cases where this skill is used, so your example falls under it.